**Q: What goes in the types file for a Claude Code mod's `$.state`? Format?**

It is a TypeScript declaration file that extends the `PluginState` interface of the `claude-code` module. `$.state` is the mod's session-long reactive storage, and the file lists what it holds. The outer key is your plugin's name, and each entry beneath it names one value and gives its type. For a plugin called `hello-tabs` with a current tab and a counter, save this as `hello-tabs/types/index.d.ts`:

```typescript
declare module 'claude-code' {
  interface PluginState {
    'hello-tabs': {
      tab: 'one' | 'two'
      count: number
    }
  }
}
```

Here `tab` may be only `'one'` or `'two'`, and `count` is a number.